The Meeting Request Extractor, a TypeScript listener (event-triggered script) in the Claude Agent SDK email agent demo, screens each email by subject before it involves a model. It lowercases the subject and looks for "meeting", "schedule", "call" or "sync". With no match, the handler returns, and `context.callAgent`, the demo's method for prompting Claude, is never called.

```typescript
const subject = email.subject.toLowerCase();
const hasMeetingKeywords =
  subject.includes("meeting") ||
  subject.includes("schedule") ||
  subject.includes("call") ||
  subject.includes("sync");

if (!hasMeetingKeywords) return;
```